**Q: How many toxicity tables does the clinical-trial-protocol skill produce, and how are they laid out?**

When an intervention needs dose modifications, Anthropic's clinical-trial-protocol skill (anthropics/healthcare repository) tells Claude to generate 3-5 tables in protocol Section 6.2, one per major toxicity category relevant to the intervention. It supplies templates for hematologic, hepatic, renal and intervention-specific toxicity.

The hematologic, hepatic and renal templates share six columns: Toxicity, CTCAE Grade (the adverse event severity grade), Action, Hold Until, Dose Level on Restart, and Discontinuation Criteria. In the renal table the second column reads "CTCAE Grade or CrCl", because some rows are based on creatinine clearance rather than a grade.